**Trigger phrases for estate-and-tax-brief**

The estate-and-tax-brief skill, in Anthropic's Claude for Financial Advisors plugin, lists the phrases that trigger it. Three name the brief directly: "estate brief", "estate meeting brief" and "estate and tax brief". Four refer to a client, with [client] standing for the name: "estate plan review for [client]", "check [client]'s trust funding", "are [client]'s beneficiaries up to date" and "does [client]'s estate plan match their accounts".